A hotel chain's developer runs housekeeping tools in a container reachable only by an internal hostname. He wants Claude's requests to land on that container and wonders where the outside name gets tied to the inside address.

In MCP tunnels on Claude Platform (research preview), which let Claude call private MCP (tool) servers, the proxy's config holds that mapping. The local quickstart writes `config/mcp-proxy.yaml` from a macOS or Linux shell, which fills in the exported `TUNNEL_DOMAIN`:

```bash
cat > config/mcp-proxy.yaml <<EOF
listen_addr: ":8080"
tunnel_domain: ${TUNNEL_DOMAIN}
tls:
  cert_file: /data/tls.crt
  key_file: /data/tls.key
routes:
  echo: http://hello-mcp:9000
EOF
```

The proxy listens on port 8080 and reads its certificate and key from `/data`. Under `routes`, the entry `echo` points to the sample server at `http://hello-mcp:9000`, so Claude reaches that server at `https://echo.<your-tunnel-domain>/mcp`.